A plugin skill such as `/design-handoff`, from the Design plugin for Claude, is a starting point. Users can customize it with their own practices and expertise by talking with Claude, or they can save what they have done as a skill of their own. One prompt in Claude Cowork covers either route:

```
Make what we've done in this task so far into a skill, or edit the /design-handoff skill with my feedback.
```